**Getting a working key before integrating with Claude Tag**

A developer who needs credentials for the beta Claude Tag API has to ask the primary owner of the Claude Enterprise organization, because that role creates the key. Generating one in the Claude Console is a dead end, since the API doesn't accept such a key. The primary owner instead opens claude.ai and creates an Enterprise Admin API key on the API settings page, found under **Organization settings > API** (https://claude.ai/admin-settings/api-access).